Daniel, a consultant who advises IT departments, has been asked the same thing by several clients: can we collect staff feedback inside Claude with our setup? He wants a general answer before he looks at each account.

The feature in question is in-app surveys for Claude Enterprise, short cards that ask members how Claude is helping them. Two configurations affect Daniel's answer. Organizations that use customer-managed encryption keys, meaning keys that the customer manages itself, can now have surveys enabled. Organizations with a HIPAA configuration are in a different position, because surveys aren't currently available with that configuration. Daniel's check therefore has two parts: he confirms that the client has an Enterprise account, and he confirms whether it uses a HIPAA configuration. Customer-managed encryption keys by themselves do not prevent surveys from being enabled.